An agency developer, Noor, juggles eight client repositories and copies the same subagents, output styles and settings into each new one. The copies have drifted apart, and attaching a master folder as an additional directory brought in only part of the configuration.

Claude Code offers three ways to share configuration across projects:

* **User-level configuration.** Files placed in `~/.claude/agents/`, `~/.claude/output-styles/` or `~/.claude/settings.json` become available in every project.
* **A plugin.** Configuration packaged as a plugin can be distributed, and teams install it.
* **Launching from the config directory.** Running Claude Code from the directory that contains the wanted `.claude/` configuration makes the session use it.

For her own machine, Noor moves the files under `~/.claude/` and deletes the copies. When her two colleagues want the same setup, she packages it as a plugin for them to install.